**So a user of my chat app uploads a spreadsheet ten minutes into a conversation with an agent. Can the running Claude Managed Agents session take it, and does that go for every kind of attachment?**

The spreadsheet can be attached, but not every type works that way. Claude Managed Agents (beta) calls these attachments session resources, and the resource type decides the timing.

A `file` or a `github_repository` can be added to an existing session through AddResource, `POST /v1/sessions/{session_id}/resources` (`client.beta.sessions.resources.add` in Python and TypeScript). A `memory_store` is different: it attaches only when the session is created, so decide on it before calling `POST /v1/sessions`.

One exception affects your upload. If the session runs in a self-hosted environment, `file` and `github_repository` resources are rejected, and only a `memory_store` supplied at creation is accepted.